Java and Rust developers who use Claude Managed Agents (beta) get to the agents API by calling methods on the SDK client: `beta()` first, then `agents()` on its result. Classes in Java and types in Rust that go with this API begin with the prefix `BetaManagedAgents`. In both Anthropic SDKs the chained expression reads:

```
client.beta().agents()
```